`<database>_restored` is the second database that receives the backup during a self-hosted Claude Managed Agents restore, where `<database>` stands for the current database's name. Loading into a database of its own means that a failed load can't harm the current one. Before the load, stop your clients and any workers that you started yourself.